Priya maintains an order-management application written in Ruby for a small furniture retailer. Her manager wants the application to draft replies to customer questions using Claude, and Priya's first thought is to write her own request code by hand and keep it working herself.

She does not need to start from nothing. The Anthropic SDK for Ruby exists for this purpose: it provides access to the Claude API from Ruby applications. An SDK, or software development kit, is a library that a program loads so it can call a service in its own language. Priya adds the `anthropic` gem to her Gemfile, creates an `Anthropic::Client`, and calls `messages.create` from ordinary Ruby code. Her application must run on Ruby 3.2.0 or later.